Sofia, a site reliability engineer at a media company, wants a monitoring check for an identity provider that her Anthropic organization trusts. She would like a failure count, the time of the last fetch and the time of the next attempt.

A federation issuer in the Claude API, the record of a registered external OIDC identity provider, has a `poll_status` object with those three values: `consecutive_failures`, `last_fetched_at` and `next_poll_at`.

```json
"poll_status": {
  "consecutive_failures": 0,
  "last_fetched_at": "2019-12-27T18:11:19.117Z",
  "next_poll_at": "2019-12-27T18:11:19.117Z"
}
```

Her check calls the beta Get Federation Issuer endpoint, `GET /v1/organizations/federation_issuers/{federation_issuer_id}`, with the issuer's `fdis_...` ID and reads `poll_status` from the response. She decides to have her own script raise an alert when `consecutive_failures` is above zero. The call requires an OAuth access token with the `org:admin` scope and does not accept Admin API keys.